Kenji administers an internal Model Context Protocol (MCP) server. He wants junior support staff to see only lookup tools, while senior staff also see the tools that change records. Hearing of a community group about revealing tools selectively, he assumes it will define how to do this.

That group, the MCP Progressive Disclosure Working Group, does not cover his case. Organizing and disclosing MCP primitives (Tools, Resources, Prompts, Tasks) to clients based on their privilege level is what the group calls organization for security. It regards this as an important problem, but one beyond its mandate.

The group's own problems concern long flat lists of primitives: context overload in an LLM, token cost and latency, and poor developer experience. If Kenji's tool list were also too long for a model to choose from well, that part would fit. Deciding visibility by privilege level would not.